# Code review: a Claude Code MCP allowlist that doesn't lock anything down

A colleague proposes these managed settings, intending that only approved MCP servers run in Claude Code:

```json
{
  "allowManagedPermissionRulesOnly": true,
  "allowedMcpServers": [
    { "serverName": "github" },
    { "serverName": "claude.ai Slack" }
  ]
}
```

**Wrong lock key.** `allowManagedPermissionRulesOnly` concerns permission rules and does nothing to enforce the MCP allowlist. The key needed here is `allowManagedMcpServersOnly`. While it is off, any user can widen the allowlist from any settings file, `~/.claude/settings.json` included. Set it to `true` together with `allowedMcpServers` in a managed settings source.

**`github` matches only a label.** A `serverName` entry compares against the label the user assigned, and a user can call any server `github`. Name entries are not a security control in either the allowlist or the denylist. Identify servers with `serverUrl` (remote servers) or `serverCommand` (stdio servers) in the managed allowlist.

**`claude.ai Slack` is not a valid allowlist name.** Within `allowedMcpServers`, `serverName` may hold only letters, numbers, hyphens, and underscores, and this value has a dot and a space. A claude.ai connector that Claude Code fetches itself is allowlisted by `serverUrl`. Connectors that a cloud host delivers to self-hosted sessions use a different set of entries.

A revised version, with one remote server and one stdio server:

```json
{
  "allowManagedMcpServersOnly": true,
  "allowedMcpServers": [
    { "serverUrl": "https://mcp.example.com/*" },
    { "serverCommand": ["npx", "-y", "@modelcontextprotocol/server-filesystem", "."] }
  ]
}
```

Add a further `serverUrl` entry for the Slack connector's URL if it should stay available. Some servers skip the allowlist check even with this configuration, including those the organization provides through `managedMcpServers`.